On WSL, a broken resolver can carry over from the host, and on Linux generally the configured nameserver may be unreachable. Either condition can leave Claude Code showing an `Unable to connect to API` error even when a `curl` request to the Claude API host, `api.anthropic.com`, gets through from the same shell. The place to find the unreachable nameserver entry on these systems is `/etc/resolv.conf`.